**Briefing: access requirements for Zoom's MCP servers**

*Subject:* what the partner-built Zoom plugin for Claude, in the anthropics/knowledge-work-plugins GitHub repository, says about authentication, scopes and feature prerequisites for Zoom's hosted Model Context Protocol (MCP) servers.

*Authentication.* User OAuth is the primary documented path. The plugin's zoom-mcp skill treats it as the expected auth model for the Zoom MCP servers that come bundled with the plugin.

*Where scopes are published.* The hosted surfaces advertise the scopes they support through OAuth protected-resource metadata. Both lists below reflect what that metadata currently exposes.

Zoom MCP, seven scopes:
- `ai_companion:read:search`
- `meeting:read:assets`
- `meeting:read:search`
- `cloud_recording:read:content`
- `cloud_recording:read:list_user_recordings`
- `docs:write:import`
- `docs:read:export`

Whiteboard MCP, three scopes:
- `whiteboard:write:whiteboard`
- `whiteboard:read:list_whiteboards`
- `whiteboard:read:whiteboard`

Each list holds exactly one scope with `write` in its name: `docs:write:import` for Zoom MCP and `whiteboard:write:whiteboard` for Whiteboard MCP. The other six and two, respectively, have `read` in their names.

*Feature prerequisites.* Scopes are one requirement, and Zoom's AI Companion features are another. Features such as Smart Recording and Meeting Summary are prerequisites for useful semantic retrieval and for recap-linked content. The skill adds a warning about them: "They do not replace the required OAuth scopes." A setup meant for semantic meeting retrieval therefore needs both the AI Companion features and the required scopes.